**Complex diagnostic scans and Claude vision**

Complex diagnostic scans, such as CTs and MRIs, lie outside what Claude vision is designed to interpret, on Claude Opus 5.6 or any other Claude model. General medical images are a different case, since Claude can analyze those. Whatever the image, the resulting output should not be considered a substitute for professional medical advice or diagnosis.